**Zero Data Retention for Claude Code on subscription plans**

Zero Data Retention for Claude Code is available on only one Claude subscription plan, Enterprise. Pro, Max, Ultra, and Team don't offer it. It is also not included in the standard Enterprise plan: Anthropic must enable it separately, and only for qualified accounts. This describes claude.ai sign-ins, while the Anthropic Console and the cloud providers have their own conditions for Zero Data Retention.